A test that expects two identical Claude requests to return matching text might fail. Setting temperature (the control for randomness in the model's predictions) to 0 does not guarantee a match. Switching between Anthropic's first-party inference service and a third-party cloud provider does not guarantee one either, since the behavior applies to both. What the test has run into is non-determinism across API calls.